Compliance Access Keys carrying the `read:compliance_user_data` scope are the credential for the Compliance API session endpoints, which return session transcripts to Claude Enterprise organizations. The scope is required for both endpoint families: local (sessions on users' machines) and remote (sessions in the cloud). Admin API keys, which have the form `sk-ant-admin01-...`, are not accepted by either family, and a call authenticated with one returns 403 Forbidden.